**Git instructions appear where a branch switch was expected**

Lucía, a mobile developer, has a wrapper script around Claude Code that counted on her checkout being moved to the right branch for her. After an update the script fails with exit status 1, the output lists some git commands, and her branch is unchanged.

Her script calls `claude --teleport` with `-p`, and that command changed. Claude Code 2.1.330 (November 20, 2026) changed `claude --teleport` so that, in some setups, it prints the git commands for switching branch instead of running them. With `-p`, the command exits 1 until the branch is switched.

The fix is to run the printed git commands to switch branch and then run the `claude --teleport` command again. Retrying with `-p` without switching keeps returning 1. The change applied only to some setups, so a teammate may not see it.